# Support reply: restoring summaries in a Ruby app on Claude Opus 5.6

**Customer message.** "Our Ruby app used Claude Opus 4.1 with thinking on and displayed the reasoning summaries in a side panel. On Claude Opus 5.6 the panel is blank. What do we change?"

**Reply.** Claude Opus 4.1, like Claude Opus 4.5 and 4.6, summarizes its reasoning by default when thinking is on. Claude Opus 5.6 leaves `thinking` blocks empty until you request summaries through the `display` field of `thinking`. In Ruby the field is named `display_`, and in C# and Go it is `Display`. The Messages API value that restores your panel looks like this:

```json
{ "type": "adaptive", "display": "summarized" }
```

Note one property of `"summarized"`: reasoning summaries arrive mixed with summaries of progress updates, the longer passages that Claude Opus 5.6 writes between tool calls.

If some screen should show only what the agent is doing, use `"updates"` for those requests. It returns a summary of each progress update while the reasoning stays hidden. Because `"updates"` is a beta value, it works only with the `thinking-display-updates-2026-08-18` beta header.

Whichever value you choose, handle the response this way:

1. Go through the content blocks in the order received.
2. Render every `text` block.
3. Render a `thinking` block when it has content, and skip it on screen when it is empty.
4. Limit the summaries to display. They are not the original wording of Claude Opus 5.6.

Prompting the model for progress updates is a further option to consider alongside the `display` setting.